Messages to a photo editing app all carry one tag, "Product". Under it sit shoppers asking what the paid plan costs, users who can't find the crop tool, and people annoyed by the new toolbar. The developer wants Claude to send them to sales, to tutors and to the product team.

Ticket routing with the Claude API depends on well-defined user intent categories, which describe what the customer wants. Three example categories split this pile:

* **Product information:** feature inquiries, product compatibility questions, pricing information, availability inquiries.
* **User guidance:** how-to questions, feature usage assistance, best practices advice, troubleshooting guidance.
* **Feedback:** bug reports, feature requests, general feedback or suggestions, complaints.

With these, the price question is product information, the crop tool question is user guidance, and the toolbar grievance is feedback. They are examples, offered as a starting point for the app's own list.